Claude Opus 5 was trained on data up until May 2026. That date is its knowledge cutoff, the point up to which its training data extends. It falls one month before the June 2026 cutoff of Claude Opus 5.5 and four months after the January 2026 cutoff of Claude Opus 4.8. Opus 5 may not be aware of events or information from after May 2026.